An events coordinator at a trade association sees that video costs are high this month and wants to know which few gatherings ate most of the time. Scrolling through every session would take an afternoon.

The Zoom plugin's minutes-calculation guide, part of the anthropics/knowledge-work-plugins repository, includes a shortlist in its `getUsageDashboard()` example. Zoom's Video SDK bills by participant-minutes, so a 30-minute session with 4 participants counts as 120. The example ranks the month's sessions by that number, largest first, and keeps ten:

```javascript
topSessions: usage.sessions
  .sort((a, b) => b.participantMinutes - a.participantMinutes)
  .slice(0, 10)
```

The `usage` object comes from `calculateMonthlyUsage(year, month)`. Subtracting `a` from `b` in the comparison puts the sessions in descending order, and `.slice(0, 10)` trims the list. The coordinator reads the result under `topSessions`.